**Q: I want hookify to flag risky shell commands. Which regexes are a sensible starting point, and do I need a separate rule for each?**

Rules with `event: bash` match Bash tool commands, and the hookify plugin's writing-hookify-rules skill lists common patterns in three groups:

- Dangerous commands: `rm\s+-rf`, `dd\s+if=`, `mkfs`
- Privilege escalation: `sudo\s+`, `su\s+`
- Permission issues: `chmod\s+777`, `chown\s+root`

Separate rules aren't needed, because `|` means OR in a regex and joins several patterns in one line. The skill's example takes one pattern from each group:

```markdown
---
event: bash
pattern: sudo\s+|rm\s+-rf|chmod\s+777
---

Dangerous command detected!
```